Two colleagues compare screens. On Lucia's laptop, Claude Code lists their shared remote MCP server as `cached`. On Ben's it never does, though both use the same server every day. Ben wants the same behavior.

The difference is the MCP discovery cache, which is off by default unless a gradual rollout has enabled it for the account. With the cache on, a remote HTTP or SSE server that has been used before can show the `cached` status. That status requires Claude Code v2.1.221 or later.

`MCP_DISCOVERY_CACHE` puts the choice in Ben's hands: `1` turns the cache on, and `0` keeps it off. He adds it to `~/.claude/settings.json`:

```json
{
  "env": {
    "MCP_DISCOVERY_CACHE": "1"
  }
}
```

Should Lucia prefer no cache, she sets `0`.